Gardeners upload photos of sick leaves, plus years of typed planting notes, to a plant-care app. The developer has been trimming the notes to a few paragraphs and running photos through a separate captioning step. He also hopes to get an annotated picture back.

Claude Opus 4.7 (`claude-opus-4-7`) removes the need for both workarounds. It accepts text and images as input, so the leaf photos can go in directly beside the notes. Its context window is 1M tokens, roughly 555k words on the current tokenizer, which leaves ample room for the full planting history. On the synchronous Messages API, a reply can reach 128K tokens. The annotated picture is out of reach, because Claude Opus 4.7 produces text only. It is also a legacy model, and Claude Opus 5.6 is the current Opus model to consider.